**Open lists in a Claude Code gateway**

"Open lists" describes how an LLM gateway, the service that relays Claude Code's requests upstream, should regard the request headers and body fields it handles: as sets that will grow, not closed sets. Claude Code adds capabilities from release to release. Those capabilities reach the gateway as new values in the `anthropic-beta` header, as new fields in the request body, and now and then as entirely new `anthropic-*` or `x-claude-code-*` headers.